**Phantom rows and multi-sheet workbooks in a TRES contact import**

The Python library openpyxl occasionally reports trailing rows at the foot of a worksheet that contain nothing but `None`. Discarding every row whose cells are all `None` or empty strings keeps these out of an import. A second question with XLSX files is which sheet to read: a sheet called "Contacts", in any letter case, is preferred, with the first sheet as the fallback. Both rules belong to tres-import-contacts, the TRES Finance plugin's contact-import skill for Claude Code.